**Q: Before I borrow the Claude Cookbook reranking function: does a failed API call or an unparseable reply break retrieval?**

Neither case stops it, because `rerank_results` in the Claude Cookbook guide "Retrieval augmented generation" (July 2, 2024) has two fallbacks. When no valid document indices can be parsed from Claude's reply, the Python code uses the top `k` documents in their original vector search order:

```python
if len(relevant_indices) == 0:
    relevant_indices = list(range(min(k, len(results))))
```

The Claude call and the parsing sit in a `try` block. If any exception occurs there, the function prints the error and returns the first `k` results without reranking:

```python
except Exception as e:
    print(f"An error occurred during reranking: {str(e)}")
    return results[:k]
```

The first fallback triggers only when zero indices were parsed.